A busy privacy counsel has a few minutes before a call and wants to get started now, without losing the chance to do a thorough setup later.

The cold-start interview of the `regulatory-legal` plugin in anthropics/claude-for-legal asks "Quick or full?" at the outset. The quick version takes 2 minutes and captures his role, practice setting and primary regulatory regime. The full version takes 15 minutes and adds the full watchlist of regulators, materiality thresholds (what he counts as material), feed cadence, the policy library index and comment-period sources.

Choosing quick does not lock him in. He can upgrade at any time with:

```
/regulatory-legal:cold-start-interview --full
```

He can take the 2-minute path before his call and run the `--full` command when he has a quarter of an hour.